**Experimental settings during a measured search**

Experimental settings in a measured latency-optimization search for a Claude API workload stay in the test runner or behind a flag for as long as the search runs on the eval. Only afterward are the chosen result's changes applied. They arrive as uncommitted edits made one change at a time, or as one patch file per change where the project's developer is away, and they are committed only on that developer's word.